**Kubernetes in production, Compose in staging: how do both migrations avoid the pooler?**

*Both of our self-hosted Claude Managed Agents installs are older than 0.17.0, and all database traffic passes through a connection pooler in transaction mode.*

When you upgrade from 0.17.0 or earlier, a migration that connects through a transaction-mode pooler makes the upgrade fail, so each install needs a direct database connection for its migration. The setting has a different name on each platform:

| Platform | Setting |
| --- | --- |
| Kubernetes | `migrate.database.url` in the server values file |
| Docker Compose | `store.migrate_database_url` |

Give each one a connection string that goes to the database itself rather than to the pooler, and set it in the new release's files.